**A chart saved as WebP, a diagram saved as GIF**

Someone building a slide-review tool has charts in WebP and diagrams in GIF, and wonders whether Claude can read them. Both formats are supported in Messages API requests, under the media types `image/webp` and `image/gif`. So are JPEG (`image/jpeg`) and PNG (`image/png`). The tool can supply each picture through a `base64` source or through a `url` source. Claude's ability to read images as well as text is called vision.